Market and portfolio work is covered by five tools in one real estate plugin for Claude: `market_analysis`, `portfolio_market_comparison`, `best_demonstrated_practice`, `Portfolio_Performance_Benchmark_Comparison` and `Rent_Growth_Submarket_Comparison`. The plugin's Claude marketplace description says it can benchmark portfolios against their markets and pull rent trends. The plugin that includes these five tools is Yardi Matrix.